**Should the sample I show Claude be about one of the actual vendors I want evaluated, or something else?**

Use a stand-in for the sample and name the real vendors afterward. Constraining Claude with an example has two moves: show one specimen of the output structure, then say which items to process with it.

Anthropic's market-intelligence prompt works this way. Its specimen is a `<competitor>` block for a placeholder company, "Rival Inc", whose fields hold descriptions such as "A 50-word summary." rather than real analysis. The final line then points the format at the real targets:

```text
Now, analyze AcmeGiant and AcmeDataCo using this format.
```

For vendor reviews, write a single block for a made-up vendor and finish with a sentence that lists the real ones and says "using this format."